Connect tokens and setup tokens are the two token types of a Claude Enterprise MCP tunnel. With a connect token, any tunnel client that connects can receive any request for the tunnel. With a setup token, the holder can add or revoke a certificate authority (CA) on the tunnel. An Owner creates both on the tunnel's page in claude.ai, where each is shown once, and sends them to the engineer through the organization's secrets manager. API key creation must be turned on, or the Owner can't create them.